**A "Yes" for ZDR says nothing about your BAA**

Seeing "Yes" in the zero data retention (ZDR) column for a Claude API feature doesn't establish that protected health information (PHI) may pass through it. Coverage under your Business Associate Agreement (BAA) is a separate question. The web fetch tool, for instance, is ZDR eligible yet rated "No" for HIPAA and listed as not covered. So the feature eligibility tables are only part of the check before sending PHI; the other part is the HIPAA Implementation Guide at trust.anthropic.com/resources.